**Claude Opus 4.7 and `role: "system"` messages**

Claude Opus 4.7 returns a 400 error for `role: "system"` messages, which only select Claude models accept. For such a model, keep the messages in your stored history but omit them from the request. Any instructions or tool changes the model needs go in that request's top-level system prompt and tools. Build the request in the code that chooses the model, such as your router.